**Overriding the config of one browser tool**

The Claude platform's beta Messages API defines config overrides for browser tools on a per-tool basis, each in its own object type. For the tool that sets files on a file-input element, `file_upload`, the object is `BetaBrowserFileUploadConfig`. Overrides for `double_click` live in `BetaBrowserDoubleClickConfig`, and those for the tab-closing tool `close_tab` live in `BetaBrowserCloseTabConfig`.